From a train, an architect opens Claude Mobile and wants Claude to reach a drawing list saved on her office computer. On a Claude Enterprise plan, for members whose role is "Custom," the custom role capability that governs this is Computer access.

Computer access lets members reach their computer's files, apps, and browser from scheduled tasks, Claude on the web, or Claude Mobile. It also applies to chats in the new unified Claude experience, which combines chat and Cowork, when those chats connect to a user's computer. An Owner finds it under Remote sessions on the role's Capabilities tab in Organization settings > Roles.

Two things stay unchanged either way. Sessions run from Claude Desktop on that computer aren't affected, and neither is Claude Code remote control, which is a separate capability.